A developer at a small outdoor-gear retailer wants an Anthropic-hosted assistant to look at the shop's stock and prices, but she wonders how an agent running on Anthropic's platform reaches systems that live on her own servers. Anthropic's GitHub repository anthropics/commerce-agents answers this with merchant-mcp-server, found under `merchant-agent/managed-agents/`. It is the MCP server that a hosted merchant agent on Managed Agents calls over streamable HTTP. The server exposes the merchant tools over a `MerchantBackend`, the layer that connects to the merchant's own systems, so calls travel from the hosted agent to `merchant_mcp_server.py`, then to the backend, then to her systems. She can try it before writing any integration, because by default it serves the retail example's mock merchant.